**Where empty `settingSources` matters most in the Claude Agent SDK**

`settingSources: []` in TypeScript and `setting_sources=[]` in Python isolate a Claude Agent SDK agent from filesystem settings. That isolation is especially important in CI/CD pipelines, deployed applications, test environments, and multi-tenant systems, since local customizations should not leak into any of them. Two cautions apply. The Python empty list isolates only on SDK versions later than 0.1.59, because earlier ones handled it like an omitted option, and some inputs are read even when the list is empty.